After a failed nightly update, the on-call engineer at a solar installer wants to know whether a Claude Tag Bundle still matches yesterday's configuration. One request for repositories and one for plugins both came back `503` from the Claude Tag API, a beta for Claude Enterprise organizations.

Neither status proves that nothing changed, and the two lists fail for different reasons:

- **Repositories:** GitHub failed or refused Claude's requests, or Anthropic couldn't complete a check. The API might have stored part of the change or all of it.
- **Plugins:** Anthropic couldn't read the list or couldn't complete a check. The API might have stored the change.

The engineer should read both lists again and compare them with what was sent. The repository list deserves an entry-by-entry check, since a partial result is possible there.